**The `anthropic_skills` data source**

`anthropic_skills` is a data source in the Anthropic Terraform provider, which is installed from the Terraform Registry under the address `anthropics/anthropic` and is in public beta. It fetches a list of skills and exposes them through `items`, a read-only Attributes List. Two arguments are available and both are optional: `max_items` limits how many skills are fetched, and `source` filters them by origin. Because the provider is beta pre-release software, breaking changes may require updates to a configuration.

```hcl
data "anthropic_skills" "example" {
  max_items = 10
  source    = "custom"
}
```